**List Invites in the Claude API**

An invite is an object that records an invitation sent to an email address, together with a role and a status. The Claude API's beta organization API lists an organization's invites through the List Invites endpoint, `GET /v1/organizations/invites`.

No query parameter is required. The endpoint accepts six, all optional: `after_id`, `before_id`, `email`, `limit`, `roles[]` and `statuses[]`. It also takes an optional `anthropic-version` header. The simplest call uses no parameters:

```bash
curl https://api.anthropic.com/v1/organizations/invites \
    -H 'anthropic-version: 2026-10-21' \
    -H "Authorization: Bearer $ANTHROPIC_API_KEY"
```

A successful response has four top-level fields. `data` is an array of `BetaOrganizationInvite` objects. `first_id` and `last_id` are each a string or null and give the first and last ID in `data`. The boolean `has_more` indicates whether more results exist in the requested page direction.

An example invite inside `data` looks like this:

```json
{
  "id": "invite_015gWxCN9Hfg2QhZwTK7Mdeu",
  "accepted_at": "2019-12-27T18:11:19.117Z",
  "created_by": {
    "type": "user_actor",
    "user_id": "user_01WxYzAbCdEfGhJkMnPqRsTu"
  },
  "email": "user@example.com",
  "expires_at": "2024-11-20T23:58:27.427722Z",
  "invited_at": "2024-10-30T23:58:27.427722Z",
  "rbac_group_ids": [
    "string"
  ],
  "role": "admin",
  "status": "pending",
  "type": "invite"
}
```

In this example the `type` is `invite` and the `id` starts with `invite_`. Three timestamps appear: `invited_at`, `expires_at` and `accepted_at`. `rbac_group_ids` is an array of strings, and `created_by` is an object whose `type` is `user_actor` and which carries a `user_id`. The `email`, `role` and `status` fields hold the kinds of values that the `email`, `roles[]` and `statuses[]` filters narrow on.